**Finding an agent's own ID among its subagents**

Reading a Claude Managed Agents agent may show its own `id` and `version` in its list of subagents or of workflow agents. That is allowed, even though an agent that has `multiagent` set can't be placed in `subagents.predefined_agents` or `workflows.predefined_agents` of a different agent. The restriction concerns other agents' lists, and self-reference is the exception. It's written as `{"type": "self"}`:

```json
"subagents": {
  "type": "enabled",
  "predefined_agents": [{ "type": "self" }]
}
```

This is beta behavior of the `multiagent_20261001` type, which Amazon Bedrock doesn't accept.